A commercial counsel at a hotel group can see that a software contract renews soon. The date alone doesn't tell her who uses the software or whether the vendor is free to raise the price.

Output from the renewal-tracker skill goes beyond dates. The skill, part of the commercial-legal plugin in Anthropic's claude-for-legal GitHub repository, includes recommended actions in its report. The first kind says whom to ping: the business owner, taken from the `business_owner` field of each entry in the renewal register. The second kind says which contracts have uncapped pricing, as in an entry that reads:

```yaml
price_on_renewal: "then-current list (uncapped)"
business_owner: "jane@company.com"
```

Uncapped pricing is singled out so the team can get leverage before the notice window closes, for instance by getting a quote from an alternative vendor.